**Why layer controls around an agent that resists manipulation?**

Layering several security controls around an agent, known as defense in depth, remains good practice even though Claude models are designed to resist unintended behavior. An agent can still do something nobody intended, either because the content it processed carried embedded instructions (prompt injection) or because the model made an error. Those two sources of unintended action form the threat model for Claude Code and Agent SDK deployments. Evaluation details for a particular model are in its system card.